Read endpoints in Claude Managed Agents are capped at 1,200 requests per minute, enforced for each organization. Retrieve, list, and stream endpoints are examples of this category. The cap is independent of the Messages API rate limits. It is also four times the limit on Managed Agents create endpoints (for agents, sessions, and environments, for example), which allow 300 requests per minute.